A podcast producer records remote interviews to the cloud and often pauses while a guest fetches water. She asks her developer for a red dot that matches whether the recording is running, on hold or finished.

In the Zoom Video SDK for Web, `recording-change` fires when the cloud recording state changes. Its payload is `{ state: RecordingStatus }`, and the statuses cover her three cases. `Recording` means a recording is in progress, `Paused` means it is paused, and `Stopped` means it has stopped.

```typescript
client.on('recording-change', (payload: {
  state: RecordingStatus;
}) => {
  console.log('Cloud recording state', payload.state);
});
```

The events reference in the Zoom plugin, a partner-built Claude plugin in the anthropics/knowledge-work-plugins repository, lists this event with a table of those three statuses.